**Q: If I max out Fable in the browser, can I hop over to Claude Code or my phone and get different rules there?**

Switching apps doesn't change the rules. The usage limit and usage credit rules for Claude Fable models (Fable 5.2, 5.1, and 5) work identically across Claude on the web, Claude Mobile, Claude Desktop, Claude Cowork, and Claude Code.

Your plan decides what applies. On Max, Ultra, and premium seats on Team or seat-based Enterprise plans, once Fable has used 50% of your weekly limits, you continue with usage credits (paid usage beyond the plan) or move to another model. On Pro and standard seats on Team or seat-based Enterprise plans, Fable runs on credits from the start; standard Enterprise seats need the organization to have enabled them.